**Comparing internal sales metrics with the market**

A company's CRM data shows its own win rate and sales cycle length, but not how those numbers stack up against SaaS businesses of similar size. Claude can combine the internal metrics with up-to-date external intelligence to make that comparison. For this to work in Claude.ai, the user enables Research and asks Claude for market context such as industry benchmarks.